A news digest service is small today and wants to pay only for the requests it sends. Its developer expects steady volume next year and worries that picking where requests go now will also dictate how the service buys capacity.

For the starting phase, the choice is open. All three endpoint types of Claude Models on Google Cloud (Google managed) take pay-as-you-go traffic: global (region value `"global"`), multi-region (`"us"` or `"eu"`) and regional (a named region such as `"us-east5"`).

Provisioned throughput needs a separate check for each model. To see which endpoint types offer it, the developer opens Google Cloud's "Anthropic's Claude on Google Cloud models" page at https://docs.cloud.google.com/gemini/platform/models/partner-models/claude and follows the link to the model in question. If the digest runs on Claude Haiku 5.5, that model's page is the one to read before settling on an endpoint type for the long term.